**Q: The commerce-agents repo has more than one runtime for the merchant agent. What is the `runtime-agent-sdk` folder, and when would I pick it?**

That folder, `merchant-agent/runtime-agent-sdk` in Anthropic's anthropics/commerce-agents GitHub repository, holds the `merchant_agent_sdk` package. It runs the merchant agent, the one a business's staff use for back-office work, on the Claude Agent SDK. The SDK handles the agent loop, caching and skill loading. The package contributes the same static prompt, skills, tool contracts and executor that the sibling `runtime-messages-api` runtime uses, and adds an approving console for staged changes. Its README recommends it when your host application consumes a finished turn and the SDK's loop is what you build on.